A subtitle-localization studio hands each film distributor's jobs a credential tied to that distributor. Its developer has several workspaces in the company's Claude organization and wants to know which of them those requests land in.

In Linked billing (beta, Claude API), where customers pay for Claude usage through their own Claude organization, requests made with a customer's own OAuth access token all run in a single workspace of your organization. It is called the app's default workspace, and it is the OAuth app's `connection_token_workspace_id` setting. You choose it in the Claude Console on the app's **Client authentication** tab.

The setting isn't optional for new apps. Even an app that never uses customers' tokens needs a default workspace, because without one the last step of linking a customer, the exchange of a one-time code, fails with `unauthorized_client`.